The Claude app for Slack is the first thing installed when setting up Claude Tag, which is Claude working in a team's Slack channels on Team and Enterprise plans. Its listing is in the Slack Marketplace at claude.com/claude-for-slack, and **Add the Claude app** on the setup page opens it. Installing means clicking **Add to Slack** and approving the permissions. In most workspaces only a Slack admin can install it, and on Slack Enterprise Grid the install takes two Slack actions.